Cloud scheduled tasks in Claude Code, the saved configurations formerly named routines, are in research preview. That status applies on Enterprise plans too, and it means their behavior, limits, and API surface may change. The situation differs in two other products: on Enterprise plans with Chat and Cowork unified turned on, cloud scheduled tasks in claude.ai chat and in Claude Cowork are generally available.